An internal controls lead is asked whether staff may handle company spending through a chat assistant. His worry is simple: could a junior employee use it to skip a manager's sign-off or change something beyond their authority? Payhawk's listing in the Claude marketplace addresses this for the Payhawk plugin for Claude. According to Payhawk, every action respects the organization's approval workflows, spend policies and roles. Writes, meaning actions that create or change data, are limited to what the user could already do in the Payhawk app. In addition, sensitive actions ask for confirmation before they run. By that account, the junior employee can change no more through Claude than in the app itself.